**Q: Before I add code for this: does reminding a silent Claude agent to report progress actually work, and will it raise my bill?**

Anthropic measured it on Claude Opus 5.5. With the reminder in place, the share of coding tasks that contained a long silent stretch fell by roughly half, and there was no measurable change in cost. The reminder in question is a turn-scoped system message on the Claude API, an instruction lasting until the next user message, sent after several tool-calling steps in which the user saw nothing. Those results describe Claude Opus 5.5 on coding tasks. The pattern is in beta and uses `thinking={"type": "adaptive", "display": "updates"}` with the header `thinking-display-updates-2026-08-18`.